`headers_wo` is an optional argument of `anthropic_telemetry_destination` in the Anthropic Terraform provider. It is a sensitive, write-only map of strings containing request headers that the API sends with every delivery to the destination. Typically it holds the OpenTelemetry collector's authentication header, for example `authorization`. The API never returns the values, and reads show only `header_names`.

```terraform
headers_wo = {
  authorization = "<value>"
}
```